**Q: Nervous first-timer here. If I run the Managed Agents deploy script in commerce-agents just to see what happens, it won't actually deploy anything unless I ask it to, will it?**

Correct. `scripts/deploy_managed_agent.sh` performs a dry run by default, and it deploys only when you add `--live`. The script takes the agent directory as an argument; for the shopping agent that is `shopping-agent/managed-agents/shopping-agent`. This command, which targets a gateway through `ANTHROPIC_API_URL`, is a dry run:

```bash
# Dry run against a gateway (the default); add --live to deploy.
ANTHROPIC_API_URL=https://llm-gateway.internal.example \
  scripts/deploy_managed_agent.sh shopping-agent/managed-agents/shopping-agent
```